**We call Claude through Amazon Bedrock's Converse API. Can we use Resumable Messages there, or is it only on Anthropic's own API?**

It isn't limited to Anthropic's API, but Converse won't work. On bedrock-runtime, Resumable Messages (beta header `resumption-2026-10-08`) is available through InvokeModel only, so those calls would need to use InvokeModel. On Amazon Bedrock generally, including bedrock-runtime, the feature is not available in AWS GovCloud.

The feature, which lets you resume a paused Claude turn with a token, is in beta on each of these platforms:

- Claude API
- Amazon Bedrock (with the limits above)
- Claude Platform on AWS
- Claude Models on Google Cloud, both Anthropic managed and Google managed
- Microsoft Foundry